An empty version value is enough to make a call to the Access Transparency transparency log (beta) fail with `400`. The same status comes back for a version that is not available, or for an organization whose Compliance API is not enabled. A correct request names an available version in the `anthropic-version` header and identifies itself with a Compliance Access Key in `x-api-key`, on every path below `/v1/compliance/transparency_log/`.

```bash
curl --fail-with-body -sS \
  "https://api.anthropic.com/v1/compliance/transparency_log/checkpoint" \
  -H "x-api-key: $ANTHROPIC_COMPLIANCE_ACCESS_KEY" \
  -H "anthropic-version: 2026-10-21"
```